A developer at a podcast-hosting service runs a nightly job that tidies every Amazon S3 bucket in the company's account. She is about to add the bucket that her Claude workspace writes to, having spotted stale-looking objects under `slab-manifest/` and `media/`.

That bucket should stay off the job's list. It is customer-owned storage for Enterprise Frontier Safeguards (EFS, in beta), and the objects Anthropic writes there must be left as they are. While a workspace uses the bucket, this includes leftovers, meaning objects that no lifecycle rule in the setup files deletes.

If the service can't keep them, she should contact the Anthropic account team. The exception is when she is deleting the storage destination, Anthropic's record of the bucket. On Claude Platform, that procedure has her delete what remains under `slab/` and `media/`, without a version ID, a few days after the last data's retention period ends.